A dance teacher wants only the singing from a song, with no instruments, for a rhythm exercise in her class. She wonders whether a tool built to take voices out will also serve someone who wants to keep the voice, and what she would receive at the end.

MegaScenes' Vocal Remover plugin in the Claude marketplace includes a component named `vocal-remover`, and its description covers her case. It reads: "Use whenever the person asks for the vocals to be removed from a song, a karaoke or instrumental version, an a cappella, or a song split into stems." An a cappella is the vocals without accompaniment, which is what the teacher needs, and stems are the separate parts of a recording. According to the same description, the component delivers the result as a finished file.